Priya designs graphics on a Retina laptop and asks her team how a full-screen meeting background for their Zoom App should be prepared for high-density screens. The Zoom Apps SDK method that draws static images, `drawImage()`, does not directly support HiDPI image sizes, according to the Layers API reference in the partner-built Zoom plugin of Anthropic's knowledge-work-plugins repository.

That reference lists four steps for HiDPI or Retina displays. First, draw to the canvas using the scaling ratio, `window.devicePixelRatio`. Second, divide that ratio out of the x and y coordinates when passing them to `drawImage`. Third, keep the ratio for width and height. Fourth, be aware that a full-screen image may need to be tiled, with the screen covered in pieces. Because Priya's background fills the whole view, her team plans for the possibility of tiling.